A consultant finds a bug in a starter kit she downloaded, writes a fix, and is about to open a pull request. She also wants to reshape the code for a client's system.

The kit is Anthropic's single agent loop kit (anthropics/single-agent-loop-kit on GitHub), and its README says the project is provided AS IS. Issues and pull requests are not monitored, so fixes for bugs and implementation of feature requests cannot be guaranteed. The README labels the kit a reference implementation that is not maintained and not accepting contributions. Its suggested route is "Fork it and adapt it to your own system," so her fix belongs in her own fork. The kit is licensed under Apache-2.0, with the terms in the repository's `LICENSE` file.